A contractor named Aiko has copied a migration prompt into her editor and sees bracketed blanks throughout. She wants to fill every one correctly before handing it to Claude Code, and she is unsure where the two model names should come from.

The file is the stress-test prompt in Anthropic's Claude Code Migration Kit, `prompts/03-stress-test.md`, and it declares five placeholders:

- `[3]`: the number of files to test
- `[target language]`: the language being ported to
- `[target formatter]`: the formatter run on both trial translations
- `[implementer model]`
- `[reviewer model]`

Aiko does not choose the last two on the spot. They come from the Model plan, which was signed off earlier at the feasibility gate. She looks up that plan, copies the implementer and reviewer models from it, and fills in the remaining three blanks from her project.